**Q: Our corporate network proxy blocks a couple of the MCP servers in my Claude Code config. I've read that Claude Code retries each blocked server three times at startup. Is that still how it works?**

Not since Claude Code 2.1.290, released October 5, 2026. That version improved MCP startup behind a network proxy: a server that the proxy blocks with an HTTP 403 response is no longer retried three times. The three retries you read about were the earlier behavior.

The release note covered one case, an MCP server refused by the proxy with HTTP 403. To see whether your install is on 2.1.290 or later, check the installed version:

```
claude --version
```